**Readiness Checklist: Six Prerequisites for an AI-Native SDLC**

Anthropic's article "The path to an AI-native SDLC: where and how to start" (December 17, 2026) says an organization is ready for Step 1, agreeing on targets for its software development lifecycle (SDLC), when six statements hold for at least one team.

1. **The team uses Claude Code on real work every week.** A first rollout should make setup easy. The article's example is Stripe, which deployed Claude Code to 1,370 engineers with a zero-configuration setup that worked immediately on every developer's machine.
2. **Agents can read and check the codebase and ticket systems.** The starting repo should be one where Claude can act with full context, such as one with a corrected and merged repo map and a short, shared CLAUDE.md. All sessions there should be trackable so the team can produce evals (test cases that define correct results) to iterate downstream. Claude should also connect to the coding team's internal tools or third-party plugins.
3. **Claude Code sessions export telemetry to a system the organization already monitors.** Usage, cost and tool failures are visible for each team, which the authors say helps identify bottlenecks, build the business case and catch technical issues quickly.
4. **Limits are set on what agents can reach.** These come before agents get more autonomy.
5. **The technical setup supports success.** One command runs tests and the build, so Claude can check its own work. Code checks repeated by hand become verification skills. Claude can query at least one internal system through a tool the team designed, such as an MCP server, which gives it knowledge of the stack, company and domain.
6. **The rollout has an owner.** A directly responsible individual (DRI) or a specific team owns it, and a senior leader has agreed to champion the initiative.